**Where Claude for Healthcare Keeps Its Local Data**

Claude for Healthcare is Anthropic's plugin for healthcare work, published in the GitHub repository anthropics/healthcare. It bundles skills, such as `skills/prior-auth`, `skills/icd10-cm` and `skills/contracts`, together with MCP servers. The plugin's README marks all of it as experimental: it is provided as-is for evaluation against test or sandbox systems, and it is not validated for clinical use.

The plugin's conventions file, `plugins/healthcare/CLAUDE.md`, sets one location for anything that these parts save on the local machine. Skills and bundled MCP servers write to a path of this form:

```
~/.claude/data/healthcare/<component-name>/
```

The last segment needs care. The component name is the name of the *server*, not the name of the skill that relies on it. The contracts skill, which answers questions across a corpus of contract documents with verified citations, shows the difference. Its server writes to `documents/`, so under the default location its data lands in `~/.claude/data/healthcare/documents/`. A developer who looked for a folder named after the contracts skill would be looking in the wrong place.

The conventions file pairs this location with a prohibition: never write under the plugin install path, the directory where the plugin itself is installed. The reason given is that the install path is a versioned cache, and it is wiped on upgrade. A file saved there would be lost when the plugin is upgraded. Local data therefore belongs in the component's own folder under `~/.claude/data/healthcare/`, apart from the installed plugin files.